An engineer prototyping a new way to carry Model Context Protocol (MCP) messages is stuck on one worry. If a server can ask the client something at any moment, his design needs a line from server to client that never closes.

SEP-2260 (created 2026-02-16, Final) removes that burden for `roots/list`, `sampling/createMessage` and `elicitation/create` by requiring them to be associated with a client request. The proposal argues that this simplifies transports, the layer that moves messages between client and server. They don't have to support arbitrary server-initiated request/response flows, which require a persistent server-to-client connection. They need only request-scoped bidirectional communication: messages in both directions within a client request such as `tools/call`. `ping` is exempt from the association rule. He designs around request scope and checks the current MCP specification, since SEP-2260 omits later changes.